An organization that wants training, technical support, and co-investment from Anthropic while it develops an enterprise AI practice can apply to a program set up for that purpose. Anthropic pitches it to prospective partners as the way to build "the enterprise AI practice your customers are asking for." The program is called the Claude Partner Network, and applying is how an organization joins it.